An application that prints Claude's text as it arrives can still collect cache diagnostics, the Claude API's report of where a request diverged from the previous one. With the Python SDK, pass the earlier response's `id` when opening the stream and read `.diagnostics` from the final message. Here `client` is the SDK client, `r1` is the opted-in earlier response, `SYSTEM` is the system prompt and `messages` is the extended history.

```python
with client.beta.messages.stream(
    model="claude-opus-5-6",
    max_tokens=1024,
    cache_control={"type": "ephemeral"},
    system=SYSTEM,
    messages=messages,
    diagnostics={"previous_message_id": r1.id},
) as stream:
    for text in stream.text_stream:
        print(text, end="", flush=True)
    diagnostics = stream.get_final_message().diagnostics
```

Among the streamed events, the one holding the complete field is `message_start`.